**Writing my first custom file autocomplete for Claude Code. Does the typed text arrive as an argument, and what format do I send back?**

The text comes in on stdin as JSON. Claude Code hands your `fileSuggestion` command an object whose `query` field holds what the user has typed so far:

```json
{"query": "src/comp"}
```

Your reply is plain text on stdout, with file paths separated by newlines:

```text
src/components/Button.tsx
src/components/Modal.tsx
src/components/Form.tsx
```

Claude Code displays no more than 15 of the paths you print as `@` suggestions, and it stops waiting for the command after five seconds. Note that the status line and file suggestion gates can cause Claude Code to skip your command silently.